**What makes wider Claude use "realistic rather than theoretical"**

Scaling up Claude use becomes "realistic rather than theoretical" by shifting the heavier production work onto the Claude API, in the view of one humanitarian AI manager. To keep that growth "deliberate and responsible rather than ad hoc," his organization was building an AI adoption and governance framework. The organization is Prosper Global, and the manager is Nayid Orozco, AI Solutions and Delivery Manager, as quoted in the Claude customer story about Prosper Global.